**An old cost spreadsheet of ours has rows for Opus 4 and Opus 4.1 batches. What are the listed rates, and are those models still generally offered?**

Both models are listed at the same price for the Message Batches API, Anthropic's asynchronous bulk interface for Messages requests: $7.50 per million tokens (MTok) of input and $37.50 / MTok of output.

Each is retired, though, with its own exceptions. Claude Opus 4.1 is retired except on Claude Models on Google Cloud (Google managed) and Bedrock. Claude Opus 4 has one exception only, Claude Models on Google Cloud (Google managed). If you are updating the spreadsheet, a current point of comparison is Claude Opus 5.6, whose batch rates are $2 / MTok input and $10 / MTok output.